# How to show a gateway spend limit in the Claude Code status line

If you use Claude Code behind a Claude apps gateway with spend limits, your status line script (the shell script that receives session JSON on stdin and prints the bar at the bottom of Claude Code) can display the limit that applies to you. The data is in `rate_limits.spend_limit`, which needs Claude Code v2.1.251 or later and shows up after the session's first API response.

1. **Start with the percentage.** `used_percentage` and `resets_at` arrive with every response, so they exist whenever `spend_limit` does. The percentage runs from 0 to 100 and goes above 100 once you exceed the limit. `resets_at` gives the moment the period resets, in Unix epoch seconds.
2. **Add dollars when they exist.** `used_usd` is your estimated spend so far, `limit_usd` is your limit, both in US dollars, and `period` is `daily`, `weekly` or `monthly`. These three need v2.1.284 or later on both Claude Code and the gateway.
3. **Give each dollar field a fallback.** Your script receives the percentage before them, so they can be missing while `spend_limit` is present.

```bash
#!/bin/bash
input=$(cat)
PCT=$(echo "$input" | jq -r '.rate_limits.spend_limit.used_percentage // empty')
USED=$(echo "$input" | jq -r '.rate_limits.spend_limit.used_usd // empty')
LIMIT=$(echo "$input" | jq -r '.rate_limits.spend_limit.limit_usd // empty')

if [ -n "$USED" ] && [ -n "$LIMIT" ]; then
  echo "${PCT}% (est. \$${USED} of \$${LIMIT})"
elif [ -n "$PCT" ]; then
  echo "${PCT}%"
fi
```

The `est.` label is there because the gateway computes `used_usd` from token counts, which makes it an estimate and not a billed amount. Claude Code fetches the dollar fields and `period` in a separate request, roughly every five minutes while you send requests, so the dollars can trail the percentage by about five minutes.